Claude Sonnet 5.6 turns a given text into roughly 30 percent more tokens than Claude Sonnet 4.6, Claude Sonnet 4.5, Claude Sonnet 4 or Claude Haiku 4.5 does. Its price per token compares differently across those four. It is below the price of each of the three Sonnet models and above the price of Claude Haiku 4.5.